Kenji's startup builds a fitness coaching app on Zoom's video toolkit. His billing plan isn't called Pro or Business, so he can't tell which column of the rate limit tables applies to him.

The Zoom plugin in Anthropic's knowledge-work-plugins repository answers this in its rate limiting guide, which maps Zoom Video SDK account plans to limit tiers. Accounts on Pay As You Go, a plan marked as deprecated, use Pro limits. Accounts on Annual Prepay Monthly Usage also use Pro limits. All other Video SDK plans use Business+ limits.

Kenji only has to check his plan's name against those two entries. If his company is on Annual Prepay Monthly Usage or the deprecated Pay As You Go plan, he designs for Pro rates. With any other plan name, he designs for Business+ rates.